A junior banker has a client's slide template and a deadline, and any new slide must match the client's fonts and layouts. Claude in PowerPoint, launched by Anthropic as a research preview in beta on February 5, 2026, is aimed at that job. Like Claude in Excel, it places Claude in a sidebar, here inside PowerPoint. Claude first reads the existing layouts, fonts, and masters, and only then creates new work in-line. It can build a deck from a client template, make targeted edits to slides that already exist, or generate a first-pass presentation from scratch. At launch the preview was open to users on Max, Team, or Enterprise plans.